# Shopping agent and merchant agent: same rules, different names

The anthropics/commerce-agents repository has two reference agents, one for shoppers and one for merchants. Their safety rules share a structure, with role-specific constants and records. Two terms matter here: a fence is the labelled wrapper around third-party content, and provenance is the session's record of ids it has seen.

| Concern | Shopping agent | Merchant agent |
|---|---|---|
| Fence label and notice | `STOREFRONT_FENCE` in `shopping_agent/fencing.py` | `MERCHANT_FENCE` in `merchant_agent/fencing.py` |
| Session state | `ShoppingSessionState` | `MerchantSessionState` |
| Gate module | `shopping_agent/gates.py` | `merchant_agent/gates.py` |
| Ids a write accepts | `seen_products` | `seen_listings` and `read_listings` for staging; `seen_changes` for apply and discard |
| Memory subject | the shopper's `user_id` | the operation's `merchant_id` |

On the shopping side, the session's catalog and order reads fill `seen_products`, handled by `check_provenance` and `remember_order_items`. One allowance exists for carts: update and remove also accept a line that the cart already holds. The merchant side separates its records by stage, so staging is checked against listing ids while applying or discarding is checked only against `seen_changes`.

For either role, the fence notice is stated once in the static prompt and carries no untrusted text. Each role's `executor.py` defines `memory_subject`. The memory controls `memory_retention_days` (`with_retention`), `MemoryStore.delete_fact`, `MemoryStore.clear` and `enable_memory` work on every path without altering prompt or tool bytes. `install_memory_routes` in `examples/demo_common/memory.py` gives the examples their read and delete routes, and `clear` belongs in account deletion.